A `recommendation` value of `no_bid` on the intake form is treated by the quote-build skill of Claude for Manufacturing as advice, not as a decision. The skill tells Claude to go ahead with pricing such an inquiry only if the estimator says to. When Claude does proceed on that instruction, it must say so in the assumptions section of the quote.